**`order` on Bedrock List Sessions**

`order` is an optional query parameter of the beta List Sessions endpoint for Managed Agents on Amazon Bedrock (`GET /anthropic/v1/sessions`). It chooses the sort direction of the results, which are ordered by `created_at`, the time each session was created. The accepted values are `asc` and `desc`. When the parameter is left out, the endpoint uses `desc`, so the newest sessions come first.

```http
GET /anthropic/v1/sessions?order=asc
```